A company that received software from Anthropic's k12-teacher-skills project is being sued over an unrelated matter. Its attorney considers responding with a counterclaim that part of that software infringes the company's patent, and she checks what the move could cost her client.

Section 3 of the k12-teacher-skills Individual Contributor License Agreement (CLA), version 2.2, sets the consequence. It applies when any entity institutes patent litigation against a Contributor or any other entity, including a cross-claim or counterclaim in a lawsuit. The litigation must allege that a Contribution, or the Work (the Anthropic product contributed to), constitutes direct or contributory patent infringement. In that case, any patent licenses granted to the litigating entity under the CLA for that Contribution or Work terminate as of the date the litigation is filed. Her client would lose those licenses on filing day.